# Planning memo: refusal handling for three Claude Fable 5.2 workloads

We plan to run `claude-fable-5-2` in a live editor, an overnight catalog job and a deployment on Vertex AI. This memo states what happens in each when the model declines a request on policy grounds.

**Live editor, direct Claude API.** We will send the beta `fallbacks` parameter. With it, the API runs the declined request again on the fallback model before the call returns. The behavior is opt-in, so any code path that forgets the parameter gets a refused request that just stops.

**Overnight catalog job, Batches API.** Server-side fallbacks are not an option, because the Batches API rejects `fallbacks`. The code that assembles batch requests must not reuse the editor's request body unchanged.

**Vertex AI deployment.** The server-side parameter is unavailable there, as it is on Amazon Bedrock and Microsoft Foundry. We will register the client-side `betaRefusalFallbackMiddleware` on the TypeScript SDK client. The same substitute would apply if we later adopt Claude Platform on AWS, for which Anthropic's documentation does not list the parameter.

**Cost notes for the live editor.** A rescued call can carry two charges:

- A decline that happens mid-stream is billed at normal rates.
- The fallback model's rescue is billed at that model's own rates, with cache repricing applied automatically.

A decline that arrives before any output is a separate case. Finance should take its treatment from "How refusals are billed" in Anthropic's documentation and should not assume the mid-stream rule.